An engineering consultancy runs its work in claude.ai projects, and each department pays for its own. At month's end, the finance developer splits the total bill by headcount, and the small teams complain that they are subsidizing the heavy users.

For a Claude Enterprise organization, the Usage and Cost Analytics API removes the guesswork. It can break usage and cost down by claude.ai project, by project tag, or by both at once. A project tag is a label on a project, such as `cost_code` with the value `CC-4410`, so spend can be followed per project or per cost code.

The feature is in beta, and its beta header is `analytics-usage-cost-2026-08-24`. The two group-by values look like this in a Python SDK cost request:

```python
group_by=["claude_project_id", "tags.claude_project[cost_code]"]
```

With both values, last month's spend arrives for each project alongside its cost code.